Friday at five, a computational chemist asks Claude to run her simulation program on the university's Slurm cluster, a shared system that queues and schedules jobs. She connected the cluster to Claude Science over SSH, and her habit is to close the laptop lid and head home.

With an SSH connection, she has to keep her computer awake and the Claude desktop app open while Claude works. That also applies if she wants to open the same chat in the Claude mobile app later and ask how the job is going.

She should also know how the work is run. Over SSH, Claude runs her own programs and Slurm jobs as shell commands, with no sandbox to limit which files and sites they can reach. Those commands run as her, so they can change and delete files in the same way she can.